The BioRender connector in Claude treats searching and drafting differently when it comes to cost. Searching is free on all BioRender plans, so looking through BioRender's scientific templates or finding files does not depend on which BioRender plan the user has. Drafting a figure, whether from a description, a sketch, or a template, counts toward the user's BioRender AI usage.